**The "timed out" connector error in Claude for M365**

"timed out" is one of the errors that the Claude for M365 add-in, on third-party platform deployments, can show under a connector marked "Connection failed". It indicates that the browser gave the add-in no response. One possible reason is a slow MCP server, meaning one that took more than 15 seconds to answer. Slowness isn't the only explanation, so also check for a blocked host, missing CORS headers, and an `http` address.